Lena wants a bot that reviews her team's code and would like to see the whole path from nothing to a running TypeScript program.

The Agent SDK Development Plugin's example workflow is this very case. She creates the Claude Agent SDK project:

```bash
/new-sdk-app code-reviewer-agent
```

She answers the interactive questions with TypeScript, a coding agent (code review), and a basic agent with common features. The command then automatically runs `agent-sdk-verifier-ts`, the plugin's TypeScript verifier agent, to confirm the setup. Next she sets her API key and runs the agent:

```bash
# Set your API key
echo "ANTHROPIC_API_KEY=your_key_here" > .env

# Run your agent
npm start
```

After making changes, she asks for another check with "Verify my SDK application". The `.env` file holds her key and should never be committed.